`oneOf` can be combined with `type: "object"` in a Model Context Protocol (MCP) tool's `inputSchema`, the schema for its arguments, under SEP-2106 (created 2026-01-06, Final). The following schema lets a tool accept either an ID-based or a name-based lookup:

```json
{
  "type": "object",
  "oneOf": [
    { "properties": { "id": { "type": "string" } }, "required": ["id"] },
    { "properties": { "name": { "type": "string" } }, "required": ["name"] }
  ]
}
```

One branch requires `id` and the other requires `name`. The proposal is a historical record, with authoritative requirements in the current MCP specification and changelog.